**I'm new to self-hosting Claude Managed Agents. I was told 8 GiB of RAM is the size for heavy dynamic workflow use, so I budgeted exactly that. We also use the Files API. Does that change anything?**

It does: the Files API calls for 1 GiB more, so plan on 9 GiB per server. The baseline of 4 vCPUs and 8 GiB is for servers whose workflow runs often get near 128 workflow agents at once, the most that each server runs with the default `scheduler.max_concurrent_turns`. The Files API addition concerns memory only, so the CPU figure stays at 4 vCPUs.

A workflow run is the background execution of a script that an agent writes to start many agents and combine their results. Dynamic workflows are in beta.